"Which of these is ours?" asks a new hire at a veterinary supply wholesaler, looking at several entries under **Certificates** on the page of the company's MCP tunnel in Claude Enterprise. His plan is to guess from memory of who set up what.

Guessing isn't needed. Each install of the tunnel stack can be matched to its certificate authority (CA) by fingerprint. He prints the SHA-256 fingerprint of the install's CA certificate, which comes out as 64 hexadecimal characters, and finds the same characters in the **Certificates** list. That entry belongs to the install.

The command differs for Helm, Docker Compose and installs with their own server certificate. On a release before 3.0.0, he asks the Anthropic account team for the fingerprint instead and revokes no certificate until then. A wrong revocation makes requests fail immediately on any install still using that CA.